**Order of operations: a custodian-routed review up to drift analysis**

The portfolio-rebalance-review skill in Anthropic's Claude for Financial Advisors plugin fixes the sequence Claude follows when a custodian is the routed system, the one from which the review pulls its data.

**Before the first call.** Claude lists `${CLAUDE_PLUGIN_ROOT}/providers/`. Should a folder there bear the system's name, Claude reads all of its files and follows them throughout the read. The same rule covers every system Claude reads itself.

**Before any other pull.** A custodian recognizes accounts and owners but not households, so Claude locates the household's accounts as `partials/rules/account-only-systems.md` directs.

**During the pull.** Quantity and market value for each holding come from the custodian's positions. Its tax lots add per-lot cost, holding period and unrealized gain/loss, the inputs for separating short-term from long-term.

**When figures are shown.** Each one appears with its as-of date. Beside every household total, Claude notes that only the custodian's accounts are covered.

**Before Step 2, drift analysis.** The data-sanity gate, a set of seven checks on the holdings, runs at this point and is not skipped. Claude dispatches `Agent(claude-for-financial-advisors:holdings-sanity)` in the foreground with `run_in_background: false`. The subagent receives the holdings data, the reported portfolio or household value, and any sleeve (asset-class bucket) structure on file from the investment policy statement or model.

**If the subagent does not deliver.** Three cases send the work back to Claude: the dispatch errors, it is refused because the concurrent-subagent limit has been reached, or it has not come back by the time Claude would otherwise end its turn. Claude then runs the seven checks itself. The skill forbids both ending the turn and starting Step 2 while the gate is outstanding.